`AnthropicInferenceAccess` grants eight entries on Claude Platform on AWS: `Get*`, `List*`, `CreateInference`, `CreateBatchInference`, `CancelBatchInference`, `DeleteBatchInference`, `CountTokens` and `CallWithBearerToken`. Among the managed IAM policies, it is the narrowest one that is sufficient to run inference, and it handles synchronous requests as well as batches. Narrowest does not mean write-only: the `Get*` and `List*` entries are broad read wildcards, and attaching the policy grants them too.